Omitted before, `null` after: that was the September 18, 2026 change for Claude API requests that sent the cache diagnostics beta header but no `diagnostics` object. Until that date, such a response had no `diagnostics` field at all. From that date the field appeared with a `null` value. The change was scoped to requests carrying the header `cache-diagnosis-2026-04-07`, since cache diagnostics was still in beta at the time.